**Timeline: how Claude API calls shape an organization's Plugins over one week**

This illustrative sequence follows an administrator who works with plugin marketplaces, the places where Plugins live, through the Claude API. An installation setting states which members an organization-owned Plugin is for.

**Monday.** The administrator has a candidate marketplace in a public GitHub repository and calls `POST /v1/organizations/plugin_marketplaces/validate_repository` to learn whether it would synchronize into claude.ai. The check neither connects nor stores the marketplace. For a `.zip` of the marketplace directory, the equivalent call is `POST /v1/organizations/plugin_marketplaces/validate_archive`.

**Tuesday.** On one of the organization's own existing marketplaces, the administrator sets a default installation setting with `POST /v1/organizations/plugin_marketplaces/{marketplace_id}`. All Plugins there that have no setting of their own receive the default as their organization-wide setting.

**Wednesday.** A new Plugin is added to that marketplace without its own setting. Tuesday's default applies to it, because the default covers Plugins added later.

**Thursday.** One organization-owned Plugin needs a setting for a single RBAC Group, a group of users in the Claude Enterprise tenant. The administrator calls `POST /v1/organizations/plugins/{plugin_id}/installation_settings/{target}`, which sets or changes the setting for one RBAC Group or for the whole organization. `DELETE` on that path would remove the Plugin's own setting for either scope.

**Friday.** Updated files for the same Plugin are uploaded with `POST /v1/organizations/plugins/{plugin_id}/versions`. The Plugin's served version has not been pinned, so the new version becomes the one served to members. With a pinned served version, the upload would not have replaced it.